When a client wants a Claude Managed Agents session's events one page at a time, with an answer right away, it should poll the event list. There is no long-poll behavior here, meaning the call does not wait for something new to happen. Pagination is controlled by the `page` and `limit` query parameters, and leaving `limit` unset gives 1000. The route is `GET /v1/sessions/{id}/events`.